**Claude Code's auto mode default and existing user settings**

The Claude Code auto mode default, which Anthropic applies to new sessions on Pro, Max, and Team plans starting August 14, treats users with existing settings in two ways. For someone who has pinned a default mode, nothing changes. Someone who chose a different default themselves may see a one-time prompt that asks whether they would like to switch. Anthropic's changelog says that this prompt "may" appear, so it is not promised to every such user.